`managed-agents-2026-04-01` is the beta header for Claude Managed Agents, including its sessions (agent instances within an environment). The feature carries beta status on each of its four platforms: the Claude API, Amazon Bedrock, Claude Platform on AWS, and Claude Models on Google Cloud (Anthropic managed). Amazon Bedrock needs extra care. Most of the standard code samples for starting a session require changes there, and some parts of the standard session guidance don't apply on that platform.